Lena wrote document-handling scripts for a law firm months ago, using the beta file and skill commands of the Anthropic CLI (`ant`). After an upgrade she wonders whether her parsing code still matches what those commands return, and whether she is still depending on beta features.

Two releases explain the change. Version 1.25.0, released on 2026-08-19, recorded the Files and Skills APIs as generally available (GA), and it also added the computer use and browser use toolsets. Version 1.28.0, released on 2026-08-27, switched the beta files and skills namespaces to the GA shapes and dropped their dated beta header pins. From 1.28.0 on, even the commands in those beta namespaces use the GA shapes. Lena should check her parsing against the GA shapes wherever her scripts assumed the earlier beta ones.